An events coordinator, Fatima, runs webinars for a trade association. She has asked a contractor for a small tool that checks the Zoom account's webinar sign-up settings, changes them each season, and swaps out the branded background images.

The contractor's answer is `account:write:admin`, a classic Zoom OAuth scope (a named permission) described as "View and manage account info". In the Zoom plugin's classic scopes reference, kept in Anthropic's knowledge-work-plugins repository, this scope lists both the get and update APIs for an account's webinar registration settings, along with "Upload virtual background files" and "Delete virtual background files". It also lists the get and update APIs for account settings and for locked settings, "Update the account owner", and "Get indicators settings", which appears a second time as "Get indicators settings [Deprecated]".